# Making an authorization server connection usable in Claude Tag

An authorization server connection lets Claude Tag present a short-lived identity token to an OAuth 2.0 server that your organization runs, receive an access token in return, and call your APIs with it. Clicking **Connect server** on the **Federated agent access** page creates the connection, but whether Claude uses it depends on where it applies and on what Claude has been told.

Reach comes first. Every connection belongs to an access bundle, and Claude uses the connection only in the channels where that bundle applies, subject to the limits for channels with guests and for Slack Connect channels. A bundle that an admin created inside the **Connect an authorization server** dialog starts with no places at all, so the connection stays unused until someone chooses places for it.

Purpose comes second. Claude has to be told what the APIs are for, and an admin does that with a line in the scope's custom instructions:

```text
The internal orders API is at https://api.example.com; see GET /openapi.json for what it offers. Authentication is already set up.
```

The last sentence of that line reflects how the connection is built. Agent Proxy performs the token exchange outside Claude's sandbox and attaches the access token as an `Authorization: Bearer` header on requests to the allowed hosts. Claude can't carry out the exchange itself.

Timing also matters. A thread started after the connection exists picks it up with no extra step. In a thread that was already running, ask Claude to use the API and name its host, such as `api.example.com`. When that isn't enough, send `@Claude !restart` in the same thread, and Claude continues from a fresh session that has the organization's current configuration.